**Plan mode and auto mode with sandbox auto-allow**

Plan mode (`plan`) and auto mode (`auto`) are Claude Code permission modes, and both are exceptions to sandbox auto-allow. Auto-allow belongs to Bash sandboxing, where the operating system limits the files Claude's shell commands can write and the hosts they can reach, and it approves most sandboxed Bash commands with no prompt. Commands run in plan mode or auto mode can still be asked about or blocked by Claude Code.